**Q: How can I tell whether `ad_count: 0` from `quickdesign spy add` is real or a failed scrape, and can I retry?**

Check Meta's Ad Library directly. Open this URL in a browser, with the brand's numeric Facebook page ID filled in:

```
https://www.facebook.com/ads/library/?active_status=active&view_all_page_id=<page_id>
```

An empty page means the brand has no active ads, and you can accept the result. If ads do appear there, the initial scrape partially failed, although the brand row in QuickDesign's Spy Brands competitor ad library is otherwise correct. You can't retry it through a dedicated command, since the QuickDesign CLI has no `quickdesign spy refresh-ads` subcommand yet. The QuickDesign skill tells Claude to flag the case to the user as a known follow-up.